While writing a monitoring dashboard for a game studio, Mei notices that her parser assumes that every run describes its multi-agent setup in a single layout. She wants to confirm how many layouts it has to handle.

The beta Managed Agents Sessions API on the Claude platform defines two. `BetaManagedAgentsSessionMultiagent` is the resolved multiagent orchestration configuration as returned on a `session`, and it is one of the following:

- `BetaManagedAgentsSessionMultiagentCoordinator`, a resolved coordinator topology with full agent definitions for each roster member. Its `type` is `"coordinator"`.
- `BetaManagedAgentsSessionMultiagent20261001`, a resolved multiagent configuration with three members, as copied to the `session` at creation.

Mei splits her parser into two branches, one per variant. For the second, her dashboard labels the values as those that were copied when the session was created.